**Q: A dialog is open in my attached session and the left arrow does nothing. How do I get out?**

Press `Ctrl+Z`. In an attached Claude Code background session, that's the key to reach for when a dialog has focus and won't respond to `←`.

It detaches you and leaves the session running, but the destination depends on how you got in. If you attached from agent view (the `claude agents` screen), you land back in agent view. If you ran `claude attach` from your shell, you return to the shell. That's the difference from `←` and `/exit`, which take you to agent view in both cases. Agent view is in research preview, so its shortcuts may change.